**`agents/<agent-name>/` as a self-contained folder**

`agents/<agent-name>/` can hold all of one agent's Claude Managed Agents files, a layout that the Anthropic CLI's `ant apply` (2.18.0 or later) accepts:

```
agents/summarizer/agent.md
agents/summarizer/environment.yaml
agents/summarizer/vault.yaml             # declares type: vault
agents/summarizer/deployment-nightly.yaml
```

A file named only for its kind, such as `agent.md`, takes the directory's name. Deployments follow the pattern `deployment-<name>.yaml`. The vault file needs `type: vault`, since a filename never makes a vault outside `vaults/`.